Whether a Zoom Phone granular OAuth scope appears without a suffix depends on the endpoint group. In `granular-scopes.md`, the endpoint-to-scope reference bundled with the partner-built Zoom plugin for Claude, the Auto Receptionists, Billing Account, Blocked List and Call Handling tables show two variants only, such as `phone:read:blocked_list:admin` and `phone:read:blocked_list:master`. A group where every endpoint also has a third, unsuffixed variant is the Audio Library, which lists `phone:read:audio` alongside `phone:read:audio:admin` and `phone:read:audio:master`.